Hobby beekeepers get seasonal hive plans from an app that, on Claude Opus 4.1, reserved a set number of tokens for reasoning. After the model ID changes to `claude-opus-5-6`, the app shows only "Something went wrong," because its error handler throws away the API's message. The developer starts guessing at causes.

Logging the message ends the guessing. When Claude Opus 5.6 receives a thinking budget, meaning `thinking: {"type": "enabled", "budget_tokens": N}`, its 400 error states the fix:

```text
"thinking.type.enabled" is not supported for this model. Use "thinking.type.adaptive" and "output_config.effort" to control thinking behavior.
```

Following it takes two edits to the Messages API request. Change the thinking type to `"adaptive"`, then replace the budget with an effort level, the setting that governs how much Claude Opus 5.6 thinks, such as `"output_config": {"effort": "medium"}`. Budgets carried over from Claude Opus 4.6 or 4.5 trigger the same error.